Docker Desktop for macOS was a setup trap for NVIDIA OpenShell 0.1.2's docker driver, as Anthropic's claude-quickstarts openshell-policy project found. Each sandbox's supervisor container used host networking and dialed the gateway at `127.0.0.1:<port>`. On Docker Desktop that address is the loopback of the Linux VM, not of the Mac. A gateway published on a host port was reachable from the Mac but not from the supervisors. Running it on the VM's host network fixed that but put it out of the Mac's reach. OpenShell had not documented this.